**Controlling the Claude Code session quality survey**

On March 14, 2026, Claude Code introduced a survey about session quality as part of release 2.1.76. The survey runs at a sample rate, and enterprise admins were given the ability to configure that rate. The setting that an admin changes for this purpose is named `feedbackSurveyRate`.